**How the grader reads a text rubric**

Freeform text is what the grader sees when an outcome's rubric is supplied as text, whether it was written in markdown or as plain text. The rubric is the guide for grading what the agent produces. In Terraform, Anthropic's provider exposes the wording through the `anthropic_beta_deployments` data source as the read-only string `content`, under `items.initial_events.user_define_outcome.rubric.text`.

```text
user_define_outcome
  rubric
    text
      content   # plain text or markdown
```